**Runbook: overnight transcript cleanup with Claude Haiku 5.5 batches**

This job rewrites raw podcast-season transcripts into clean text. Nobody waits on the result, so it runs on the Message Batches API.

**Step 1. Estimate the reply in tokens.** On the current tokenizer, introduced with Claude Opus 4.7, 1M tokens holds roughly 555k words, or 2.5M Unicode characters. Models before it fit about 750k words in the same space. The other common yardstick, 200k tokens for roughly 150k words, works out to that older ratio. At 555k words per million, a 100k-word transcript is about 180k tokens.

**Step 2. Compare with the output ceiling.** The 128K max output of Claude Haiku 5.5 is the limit of the synchronous Messages API, and 180k exceeds it. Batches can reach 300K output tokens, but this is a beta capability that requires the following beta header:

```
output-300k-2026-03-24
```

**Step 3. Check the price tier.** Output costs $0.50 per million tokens while the prompt stays within 100,000 tokens, and $2.50 once the prompt is longer. A prompt containing a 180k-token transcript falls in the higher tier.

**Step 4. Apply the batch discount.** The Batch API takes 50% off input and output alike, so 180k output tokens cost about $0.23 rather than $0.45.

**Step 5. If a substitute model is needed,** choose one that the header also covers: Claude Sonnet 5.5, Claude Sonnet 5, Claude Sonnet 4.6, Claude Opus 5.5, Claude Opus 5, Claude Opus 4.8, Claude Opus 4.7, or Claude Opus 4.6.